# Decision guide: will a theme mod change what I see in Claude Code?

A theme mod is a Claude Code plugin whose code calls `$.theme.set`. These questions show what to expect from one.

**Where are you reading messages?** A `style` object, which sets bubbles, font, and text size, takes effect in the Claude Desktop app's Code tab. Messages in the terminal, the VS Code extension, and the mobile app appear without it.

**Which Claude Code version runs in the Code tab?** Message styles need v2.1.329 or later. Earlier versions reject any `$.theme.set` call that includes `style` or `sound`. A mod that must keep its colors and backdrop on those versions should catch the error, log it, and call again with `style` and `sound` left out.

**Do you want a style plus colors or a backdrop?** Use one mod and one call, such as `$.theme.set({ colors: theme, style })`.

**Which part do you hope to restyle?** A style reaches message text, headings in replies, your messages, Claude's reply blocks, and tool call rows. Code blocks, the prompt box, permission prompts, and the questions Claude asks in a dialog retain the app's appearance.

**How do you connect?** On Claude Desktop v5.11492.5 or earlier with a third-party provider instead of a Claude account, the Code tab holds on to its own colors, and checking for faults isn't needed.

**Are colors absent or gone in any other setup?** Four causes are worth checking: an old version, a mod that didn't load, a refused theme, and a different `$.theme` call. For an old version, update the Desktop app, restart it, and begin a new local session in the Code tab. Ask Claude for the mod once more in that session if Claude wrote it.